A first-year teacher is about to teach decimal multiplication for the first time. He can do the math himself, but he cannot predict where students will go wrong or what to say when they do.

The third section of a math plan from the `k12-lesson-plan-creation` skill, part of Anthropic's k12-teacher-skills repository, addresses this. Titled "Vocabulary & anticipated challenges", it lists 3–5 key terms with brief definitions, and 2–3 misconceptions. Every misconception is written in three parts:

- *What students do*
- *Why it happens*
- *Teacher move*

He therefore gets the error to watch for, its cause and a response, all in one entry. The section is prescribed on both of the skill's curriculum paths, whether or not the teacher is treated as using Illustrative Mathematics.